The session endpoint `POST https://api.anthropic.com/v1/sessions/$SESSION_ID` handles two budget operations in Claude Managed Agents (beta `managed-agents-2026-04-01`), and the request body decides which one runs. A `budget` object with `"type": "limit"` and `max_list_cost` changes the hard spend cap, provided the new figure exceeds the list cost already consumed. A `null` budget removes the cap entirely, and that removal is permanent.

Change the cap to $40.00 (`amount` in cents):

```json
{ "budget": { "type": "limit", "max_list_cost": { "amount": "4000", "currency": "USD" } } }
```

Remove the cap:

```json
{ "budget": null }
```